Devon has just taken over his aunt's online coffee club, which runs on Subbly, and he has added a Claude plugin to help him run it. He does not yet know whether his first question, about a messy product list and a confused customer, belongs to one part of the plugin or another.

In the Subbly Ecommerce Toolkit plugin, the component named `subbly` is the entry point. Its description begins "Start here for any Subbly task." It goes on to say it should be used when the user mentions Subbly, or their Subbly store or shop. Devon's request mentions his Subbly shop, so it meets that condition directly. The other five components, such as `subbly-catalog` and `subbly-customers-and-orders`, each cover a narrower area, while `subbly` is the one marked for any Subbly task.